# Worked example: splitting Safety Cases duties across two IAM roles

The Safety Cases API lets a team review messages that automated safety monitoring flagged. On Claude Platform on AWS, four IAM actions authorize it, so duties can be divided. This example defines a triage role and a reviewer role.

The triage role tracks cases and notices. `RevealAccountComplianceReviewCases` covers both `GET /v1/compliance/review/cases` and `GET /v1/compliance/review/cases/{id}`, and `RevealAccountComplianceReviewNotices` covers `GET /v1/compliance/review/notices`.

```json
{
  "Effect": "Allow",
  "Action": [
    "aws-external-anthropic:RevealAccountComplianceReviewCases",
    "aws-external-anthropic:RevealAccountComplianceReviewNotices"
  ],
  "Resource": "*"
}
```

This statement gives no access to the prompts and responses of flagged messages. Reading those requires `RevealAccountComplianceReviewItem`, which authorizes `GET /v1/compliance/review/items/{id}`; no other Safety Cases action does so.

The reviewer role keeps the statement above and adds a second one:

```json
{
  "Effect": "Allow",
  "Action": [
    "aws-external-anthropic:RevealAccountComplianceReviewItem",
    "aws-external-anthropic:RespondToAccountComplianceReviewCase"
  ],
  "Resource": "*"
}
```

With `RespondToAccountComplianceReviewCase`, the reviewer can call `POST /v1/compliance/review/cases/{id}/respond`. Responding closes the case. Omitting that action produces a reviewer who reads content but cannot close anything.

Both statements use `Resource: "*"` because all four actions are account-scoped. The roles divide work by action only: a reviewer for a single workspace, or for a single region, cannot be expressed. Assign these roles only to principals trusted with all of the organization's Safety Cases and flagged messages.